**I assumed `ant apply` needs me to tell it what kind of resource each file is, and that files can't point at each other. Is that right?**

Neither assumption holds. `ant apply`, the Anthropic CLI command for keeping Claude Platform resources as version-controlled files, works from files laid out per resource kind, and it infers each file's kind. It also supports path references between files, so one file can refer to another by its path. Alongside your resource files, the command uses a file named `claude-lock.json`. For automation, `ant apply` has a documented CI setup. The `ant apply` page on platform.claude.com gives the layout for each resource kind and explains how the kind is inferred.